**Scope of the deploy-and-draft client**

The Python client built in the async tools tutorial runs a `deploy` custom tool in the background and asks for a release note meanwhile. It belongs to Claude Managed Agents, a beta under the header `managed-agents-2026-04-01`, and it is written for a narrow case:

- The agent makes exactly one `deploy` call.
- The session has no budget.
- No other call waits on the client.

It also doesn't check each call's permission outcome, which limits it to tools on `always_allow`, the default for a custom tool created through the API.